Some Amplitude APIs fall outside what Claude Tag's **Amplitude** entry handles, and an admin reaches those by connecting a custom service instead of using that entry. One such API is served from `profile-api.amplitude.com` and expects a different authentication header. That API is Amplitude's User Profile API.